During a long trial, a litigator finds that daily notices about new versions of his installed skills interrupt him. He would like to hear about them less often and approve each one himself.

The Legal Builder Hub plugin, from Anthropic's claude-for-legal repository, keeps these choices in the update preferences section of his profile. It covers three settings. Check cadence can be daily, weekly or on demand. The notification channel is either Slack or in-session. The third setting decides whether updates apply automatically or the hub prompts first.

He runs `/legal-builder-hub:customize` and picks update preferences. Moving the cadence to weekly or on demand reduces how often checks happen, and switching auto-update off means the hub prompts him before applying anything. The `customize` skill handles one change at a time, so he makes them in turn.